Only one organization's ID is accepted by the IAM roles that give Anthropic access to an Amazon S3 bucket used as customer-owned storage for Enterprise Frontier Safeguards, which is in beta. This decides where the connection step has to happen. Before connecting the bucket, sign in to the Claude Console in the Anthropic organization that owns the workspaces that will use it.